`ant beta:organization:api-keys` is the `ant` CLI group for managing an Anthropic organization's API keys through the Claude Admin API. Its subcommands are `list` and `update`. The CLI name has a hyphen, while the REST path `/v1/organizations/api_keys` and the Python accessor `client.beta.organization.api_keys` use an underscore; TypeScript writes `apiKeys`. On API version `2026-10-21`, API key responses no longer include `workspace_id`, and no error says so. Read the `scope` field instead.

```bash
ant beta:organization:api-keys list --limit 10
```